**`onRawDataFrameReceived` in the Zoom Windows Meeting SDK**

`onRawDataFrameReceived(YUVRawDataI420* data)` is the callback through which the Zoom Windows Meeting SDK hands an app each raw video frame in YUV420 (I420) format. The Zoom plugin's raw video capture guide says it should return quickly. Pushing the frame onto a queue for a separate thread is the fast path, while RGB conversion, H.264 encoding or writing to disk inside the callback may drop frames. The guide contrasts both approaches in one snippet:

```cpp
void onRawDataFrameReceived(YUVRawDataI420* data) {
    // Fast: Just save to buffer/queue
    frameQueue.push(data);  // Process in separate thread
    
    // Slow: Heavy processing here
    ConvertToRGB(data);     // May drop frames!
    EncodeToH264(data);
    SaveToDisk(data);
}
```